**`owner_user_id` and leftover plugins**

`owner_user_id` is the Claude Enterprise Plugins API filter that keeps working after a plugin's owner has gone. When a member is removed from the organization, their plugins remain in the inventory under that member's `user_id`, and the filter returns them so they can be reviewed and removed. Account deletion is no guarantee either: the plugins can stay listed after the member's account is deleted. Deleting a member-owned plugin through the API requires its marketplace (plugin container) to have the `manual` source.